A team lead is preparing a study session on desktop and browser agents for three junior developers. He already has the code to show them, and he asks whether there is written guidance designed to go along with it.

The code is the computer-use-best-practices quickstart in Anthropic's anthropics/claude-quickstarts repository, a macOS reference implementation of Claude computer use. It pairs with a companion computer-use best-practices guide, published at https://claude.com/blog/best-practices-for-computer-and-browser-use-with-claude. The README says the two are intended to be read side by side. For the session, the lead can have the developers keep the guide open in one window and the repository in another. This suits the project's stated purpose, since it is meant to be read, understood and modified rather than imported as a library.